**Which inbound paths are open in Claude apps gateway on AWS?**

Only three inbound paths are permitted when you follow Anthropic's worked example of running Claude apps gateway on AWS, and each has its own security group:

- Port 443 (TCP), from the corporate network range to the internal load balancer, is opened by `claude-gateway-alb`.
- Port 8080 (TCP), from the load balancer to the gateway, is opened by `claude-gateway-svc`.
- Port 5432 (TCP), from the gateway to the Postgres database, is opened by `claude-gateway-db`.

Treat the layout as a starting point to adapt to your environment, since the example isn't a supported production deployment.